# Code review: a host check that isn't ready to ship

The driver under review subclasses the browser toolset in the Anthropic Python SDK (beta) and runs with `claude-opus-5-6`. Its URL policy, the function that vets each `navigate` URL, reads:

```python
from anthropic.tools import ToolError
from anthropic.tools.browser import BetaURLContext


def url_policy(context: BetaURLContext, url: str) -> None:
    if "://" in url and url.split("/")[2] != "example.com":
        raise ToolError(f"blocked: {url} is not on an allowed host")
```

**Schemes go unchecked.** `javascript:alert(1)` contains no `://`, so it passes. The SDK never examines a URL's scheme, which means the driver must refuse each one it doesn't intend to open, including `javascript:`, `view-source:`, `data:`, and `file:`. Allow `http` and `https` by name, since most drivers need only those.

**The egress rules don't cover this gap.** A `javascript:` URL executes script in the current page even with `javascript_exec` turned off, and a `file:` URL lets Claude read files on the browser host. Container egress rules stop neither.

**URLs with no scheme slip through.** Claude Opus 5.6 can omit the scheme, and a bare hostname skips this check entirely. Add `https://` before reading the host. Repeat the identical test in `navigate`, which gets the URL as Claude wrote it, so the checked URL and the opened URL agree.

**The host comes from a string split.** Parse the URL the way the browser does. Hostnames and URLs taken from page content can be chosen by an attacker.

**Remaining production work.** Anthropic's own example policy isn't production grade either, and readiness is the policy author's responsibility. Clicked links, submitted forms, redirects, and requests that a page makes itself are visible only to the driver, which needs request interception. Egress rules must handle what no URL check can see.